A data journalist adapting a web-research agent would like it to run shell commands and finds that it cannot. Anthropic's Chat SDK × Claude Managed Agents quickstart (`anthropics/claude-quickstarts`, `managed-agents/chat-sdk`) disables bash in `setup/create-agent.ts`:

```ts
configs: [{ name: "bash", enabled: false }]
```

The agent reads arbitrary, untrusted web pages. A prompt-injected page, an auto-approved shell and open egress together form an exfiltration path, a way for data to be sent out, and this chat UI offers no approval surface to gate it. The brief runs on web search, web fetch and the file tools instead.

The quickstart's `skill.md` advises re-enabling bash only where a human can approve tool calls. That takes this policy:

```ts
permission_policy: { type: "always_ask" }
```

It also takes a client that answers `user.tool_confirmation`.